**Code Review: Adding the Anthropic Terraform Provider to a Repository**

The pull request introduces this `main.tf` as the team's first step toward keeping Claude Platform resources in code, where changes get the same review, plan and apply as its other infrastructure:

```hcl
terraform {
  required_providers {
    anthropic = {
      source = "anthropics/anthropic"
    }
  }
}

provider "anthropic" {
}
```

**Comment 1, on `source`: approved.** The value matches the one official address, and `terraform init` will install the provider from the Terraform Registry. Reviewers should check this string on any later edit. The provider runs with access to our Anthropic credentials, so a copy pulled from some other address would be in a position to read them.

**Comment 2, on the empty provider block: change requested.** Nothing here says which organization the configuration is for. Please pin it:

```hcl
variable "organization_id" {
  type = string
}

provider "anthropic" {
  organization_id = var.organization_id
}
```

With `organization_id` set, every plan confirms that the credentials belong to that organization and goes no further when they belong elsewhere. Each engineer supplies the value with `export TF_VAR_organization_id="<organization ID>"` after `ant auth login` and before `terraform init`, `terraform plan` and `terraform apply`. The ID can be copied from the output of `ant auth status` or from the Claude Console's Organization settings page.

**Comment 3, on a missing file: change requested.** The Terraform lock file is not in the commit. Because the provider is in beta, resource types and arguments may change under us. Committing the lock file lets us pick the moment to adopt such changes.